When case notes lack something a document requires, such as the date a client entered the country, the gap is marked instead of filled with a guess. The draft then shows `[FACT NEEDED: client's entry date — get from I-94 or ask client]`. Such flags result from checking every needed fact against the intake summary or case notes and noting its origin as intake, client document or still to be obtained. Claude is given this procedure in Step 2 of the draft skill, part of the legal-clinic plugin in Anthropic's claude-for-legal repository.